Two weeks are blocked out on a sprint board for "rewrite AI layer." The product is a home-inventory app for iPhone that asks Apple's on-device model for structured item records, streams descriptions into the view, and lets the model call the app's own lookup functions. The team assumes that moving to Claude means replacing all of it.

With Claude for Foundation Models, a Swift package in beta for the OS 27 releases, that rewrite is unnecessary. The package makes Claude conform to `LanguageModel`, Apple's protocol for models in the Foundation Models framework. Claude is therefore driven through `LanguageModelSession`, the API the app already uses. `respond(to:)`, streaming, guided generation, and tool calling behave as they do with the on-device model.

```swift
let model = ClaudeLanguageModel(
  name: .sonnet5,
  auth: .apiKey(ProcessInfo.processInfo.environment["ANTHROPIC_API_KEY"] ?? "")
)
let session = LanguageModelSession(model: model)
```

The `.apiKey` credential shown here is meant for development.